**Deciding whether a risky Claude tool call may run**

A forwarded email saying "approved," or a tool call from Claude claiming that a check passed, is not evidence that an application can act on. With async tools on the Claude API, the trustworthy signal comes straight from the person who approves or the system that runs the check. The application stores that signal and turns down the refund, deploy, or payment call while it is absent. This store, the application's own approval record, is what gates the call.